IAM role creation rights in the AWS account that holds your bucket amount to control over the data in EFS customer-owned storage (Enterprise Frontier Safeguards, in beta, on Amazon S3). A person who can create IAM roles there can read your Transcripts and Safety Case files, delete files, and cut off Anthropic's access. Wide Amazon S3 and AWS KMS permissions give the same reach. This matters when the account holds more than one bucket or when other teams work in it.